Before adding GitHub Actions federation with the Anthropic Terraform provider, check whether your Claude API organization has an issuer for it. If so, don't make a second one. Import it as an `anthropic_federation_issuer` resource whose `name` equals the current name. Also check which rules rely on it. An issuer behind an `org:admin` rule has to be edited through the Claude Console from then on.